A backend engineer named Tomás added a handler to print the reason whenever his Claude agent ended a run with an error result. The handler never fires. Every failure lands in the branch above it, which reports only an exit code.

The cause is clause order. In the Python Agent SDK, `ResultError` is a subclass of `ProcessError`, so an `except ProcessError` placed first also catches every `ResultError`. Tomás needs to move `except ResultError` above `except ProcessError`. The message of a `ResultError` carries the error text, so formatting the exception into a string prints it. `ResultError` requires Python Agent SDK 0.2.140 or later.

```python
import asyncio
from claude_agent_sdk import query, ProcessError, ResultError

async def main():
    try:
        async for message in query(prompt="Hello"):
            print(message)
    except ResultError as e:   # subclass first
        print(f"Query ended with an error result: {e}")
    except ProcessError as e:  # parent class second
        print(f"Process failed with exit code: {e.exit_code}")

asyncio.run(main())
```